**Q: Compose says my Agent SDK research agent container started. How do I tell if the server is actually answering?**

Call the health endpoint. The FastAPI server that hosts the Python Claude Agent SDK research agent in the Claude Cookbook's "Hosting your agent" notebook exposes `GET /health`. After docker-compose has started the container, run:

```bash
cd hosting/docker && docker compose up --build -d
sleep 3
curl -s http://localhost:8000/health
```

A working server replies with HTTP 200 and this body:

```json
{"status":"ok"}
```

The notebook pauses three seconds between starting the container and making the request. The same `GET /health` route is part of the HTTP interface shared by all three deployment tiers: Docker, Modal and Kubernetes.